**Who can link says "Test users only." What do I do at this step?**

Add your test users to the app. When you prepare a Claude Console OAuth app for sign-up from your connector, you check **Who can link** on the app's **Settings** tab, and for **Test users only** the action is to add the people you'll test with as test users. The other case differs: an app set to **Limited to your organization** needs opening to other people, which can block members who aren't test users until Anthropic approves it. Sign-up from a connector is part of signing in with Claude, a Beta Service whose behavior can change.